**Deployable Agent SDK hosting code: which platforms?**

*Agent SDK to Kubernetes. I assume Anthropic's cookbook is notebook-only and I write all the deployment code from scratch?*

No, the cookbook includes more than the notebook. The Claude Agent SDK Hosting cookbook ships with deployable code for three targets: Docker, Modal, and Kubernetes. That code sits in the `claude_agent_sdk/hosting` directory of the `anthropics/claude-cookbooks` GitHub repository, at https://github.com/anthropics/claude-cookbooks/tree/main/claude_agent_sdk/hosting.

Kubernetes is one of the three, so you have code to start from. A team using plain Docker containers or Modal looks in the same `hosting` directory. The notebook walkthrough that goes with this code is `claude_agent_sdk/07_Hosting_the_agent.ipynb`, in the same repository.